**Resuming without `BetaAutoResumeMiddleware`**

`BetaAutoResumeMiddleware` is the Python SDK helper that continues paused turns for you in Resumable Messages (Claude API, beta). Without it, or its counterpart in another SDK language, the application does the work: it sends a request that enables the feature, then passes each paused response's resumption token back in a new request until the turn ends. Adding the helper removes that loop but not the preparation. Credentials, cloud platform rules and the client timeout need checking in either approach.